Looking up a task's own source article was not an option, because it had been filtered out along with the benchmark's paper and dataset. The agent searched 12 to 33 times per task (refused attempts included) in an Anthropic web index that ended at March 17, 2026, saw roughly 25% of its fetches fail, and worked without a shell. Its search and fetch tools came from the evaluation harness and carried no charges, leaving list-price model tokens as the entire reported cost. These were the conditions of Anthropic's DeepResearch Bench II evaluation of Claude models.